Marek writes the server side for a language school's Android app. The mobile developer has asked him for "whatever we need to get into a lesson call", and Marek wants an exact list.

The Meeting SDK Android runbook in the partner-built Zoom plugin for Claude gives one under its check on required credentials. The app needs the Meeting SDK app credentials, which are a Client ID and Secret. It needs a Meeting SDK signature/JWT, and the runbook specifies that this is generated by the backend, which makes it Marek's job. It needs the meeting identifiers, `meetingNumber` and the password. Finally, a ZAK, the credential used in host start flows, is required when needed.

For Marek, the ZAK matters where a teacher starts the lesson as host. The runbook ties 401 or signature errors partly to mismatched app credentials, so the list is worth confirming early.